The research platform, for example Capital Group's, is one of the data sources that the pre-meeting skill in Anthropic's Claude for Financial Advisors plugin can draw on when building a client review prep doc. It supplies an asset manager's published research, read for a topic and never for the household. The skill limits its role accordingly: it never stands in for a CRM fact, a portfolio figure, a plan value or a meeting note.